**`output_config={"effort": EFFORT}` on every orchestrator request**

`output_config={"effort": EFFORT}` sets the effort level (`"xhigh"`, for `claude-opus-5-6`) on each main-loop call in Anthropic's Python orchestration mode example for the Claude API. Set at the top level of the request, effort needs no beta header. Toggling the fan-out mode alters neither this value nor the two tools offered. The call streams, allows 64000 output tokens, times out after `REQUEST_TIMEOUT_SECONDS` (600), and collects the complete reply with `get_final_message()`.

```python
with client.messages.stream(
    model=self.model,
    max_tokens=64000,
    system=SYSTEM_PROMPT,
    output_config={"effort": EFFORT},
    tools=[WORKFLOW_TOOL, BASH_TOOL],
    messages=self.messages,
    timeout=REQUEST_TIMEOUT_SECONDS,
) as stream:
    response = stream.get_final_message()
```